**Writing a federation rule for the Claude API and I need field names. Which claims are in Google's token?**

A Google identity token requested for Claude API Workload Identity Federation with `format=full` decodes to a payload like this:

```json
{
  "iss": "https://accounts.google.com",
  "aud": "https://api.anthropic.com",
  "sub": "104892...",
  "azp": "104892...",
  "email": "inference-worker@my-project.iam.gserviceaccount.com",
  "email_verified": true,
  "exp": 1775527120
}
```

That gives you seven claims: `iss`, `aud`, `sub`, `azp`, `email`, `email_verified`, and `exp`. The issuer is Google, and the audience is the one you asked for. For the rule, the two to match are `sub`, the service account's numeric unique ID, and `email`, its readable address.